Someone who wants Claude to work with TomTom's maps, routes, geocoding or traffic data can find a plugin for that in the Claude marketplace. It is called TomTom Maps, it can be added to Claude from its listing, and the address of that listing is claude.com/marketplace/plugins/tomtom-maps.